`stream_idle_timeout` accepts a number of seconds, or `nil` to remove the limit, in the Anthropic Ruby SDK. It determines how long a stream that is already under way may receive no data before failing. Left unset, the limit is 5 minutes. You can place it on the client or in `request_options`. A `timeout` that you set still ends any stream running longer than that timeout.

```ruby
anthropic = Anthropic::Client.new(stream_idle_timeout: 120)
```